How can a scientist get AI help analyzing sensitive data while keeping that data unshared? How should a request be phrased so that the answer arrives with its code, assumptions and sources visible for checking? And once an entire workflow has been delegated, how is the trustworthiness of its result tested? These three skills are the stated learning outcomes of a Claude Academy course in beta, AI Fluency for Scientists.